**Troubleshooting: Claude prompt caching is marked but not paying off**

*Symptom 1: the request has a `cache_control` breakpoint and raises no error, yet the response shows `cache_creation_input_tokens: 0`.*

The prefix before the breakpoint may be shorter than the model's minimum. Claude skips caching silently in that case. Compare the prefix length with the threshold for the model in use. The models with thresholds above 512 tokens are:

| Model | Minimum prefix |
|---|---:|
| Opus 4.8, Sonnet 5, Sonnet 4.6, Sonnet 4.5, Opus 4.1, Opus 4, Sonnet 4 | 1024 tokens |
| Opus 4.7, Mythos Preview, Haiku 3.5 | 2048 tokens |
| Opus 4.6, Opus 4.5, Haiku 4.5 | 4096 tokens |

These thresholds hold on every platform that offers the model. On Amazon Bedrock, also consult AWS's prompt caching documentation, which is the reference there for per-model minimums, for what happens on failure, and for the names of the usage fields.

*Symptom 2: every request misses, although the prefix is long enough.*

Caching is an exact prefix match, so look for a value that is new on each call. Search the prompt-building code for `datetime.now()`, `time.time()` or `Date.now()` in the system prompt, and for `uuid4()`, `crypto.randomUUID()` or request IDs near the start of the content. Any one of them makes each request unique. Move the value behind the last breakpoint or drop it.

*Symptom 3: the prompt is stable and long, but the hit rate is lower than expected.*

Check how traffic is routed before rewriting the prompt. The Claude API, Claude Platform on AWS and Microsoft Foundry keep a separate cache for each workspace. Amazon Bedrock and Google Cloud keep one for each organization. No platform shares entries between organizations. If two workspaces send an identical prompt on a workspace-isolated platform, each writes its own entry and reads only its own.